An IT administrator at a logistics firm has been asked to put an AI assistant inside PowerPoint for the sales team. The company already sends its AI traffic through Amazon Bedrock, and nobody on the team has a personal Claude login. She assumes she must first create an account for every salesperson.

That step is unnecessary. Claude for PowerPoint, the add-in that brings Claude into PowerPoint, can be deployed by an admin without individual Claude accounts when the organization routes AI traffic through a third-party platform. The supported routes are Amazon Bedrock, Google Cloud Vertex AI, Microsoft Foundry and an LLM gateway. One consequence is worth planning for: on these connections, the models that users see in the add-in come from the platform and the admin's configuration, not from Claude.ai model access settings.